**Reading the fine print: four claims about Resumable Messages that need a qualifier**

Short summaries of a feature tend to drop its conditions. Resumable Messages, in beta on the Messages API, continue a long Claude response across requests with a resumption token. Each summary below is close to correct, and each needs an added clause.

*"It's available on bedrock-runtime."* Amazon Bedrock (bedrock-runtime) offers the beta for InvokeModel requests only. A Converse integration can't use it, and neither can a deployment in AWS GovCloud.

*"Claude Opus 5.6 and Claude Sonnet 5.6 can resume on AWS."* AWS has three options: Amazon Bedrock, Amazon Bedrock (bedrock-runtime) and Claude Platform on AWS. Those two models are listed for the feature on the third option and on neither Bedrock offering.

*"It's eligible for ZDR."* Resumable Messages do qualify for zero data retention (ZDR). The qualifier is that a model may have data retention requirements of its own, and those stay applicable, so check the model as well as the feature.

*"So a resumable batch is eligible for ZDR too."* This inference fails. Message Batches aren't ZDR-eligible, and message threads aren't either. Their status is the same with resumption enabled as without it.

When you write down a deployment plan for the feature, record four things next to each other: the exact platform name, the operation if the platform is bedrock-runtime, the model version, and whether the requests go through a thread or a batch.